A developer editing the healthcare plugin's contracts engine in anthropics/healthcare has nothing to compile or bundle: what is written in `src` is what ships, and an edit is live at once. Type errors are caught with `bun run check` inside `servers/documents`, which applies tsc to the `.mjs` code through checkJs. For most changes a whole /contracts session is unnecessary, since JSON-RPC messages sent over stdio can exercise them. The program receiving those messages is the MCP server `servers/documents/src/index.mjs`.